**Mixed Helm and Docker Compose installs on one MCP tunnel: where do I collect fingerprints from?**

*Experienced with both, first time running the Claude Enterprise tunnel check. I was going to do one per cluster.*

Count installs, because one fingerprint per cluster can miss some. The check opens by printing the certificate authority (CA) fingerprint of each install of the tunnel. Stopped installs are included, and so are installs that share a cluster or host with another.

Target each one precisely. On Helm, use that install's own name and cluster context. On Docker Compose, use its own deployment directory. A host that was added to an existing setup uses its first host's CA. The fingerprints you gather start the list that an Owner later compares with **Certificates** on the tunnel's page.